**Can a colleague steer Claude inside your inbox or calendar?**

A teammate replying in the same thread cannot direct what Claude does in your calendar, inbox, or other tools from your own Claude account. That work answers to your requests alone. Anything Claude does there, changes included, happens under your name, just as in a direct message (DM). This is how Claude Tag treats personal connectors in a channel.